Months after a contractor left, the platform lead at a podcast network finds an old key and wants to know whether anything still uses it to pull data from Claude Platform's Compliance API.

Most calls to the Compliance API emit an activity of type `compliance_api_accessed`. A SIEM (security information and event management system) that ingests these alongside other types records who queried compliance data and when. The lead scopes the Activity Feed query like this:

```text
GET /v1/compliance/activities?activity_types[]=compliance_api_accessed
```

In the client, for each activity whose `actor.type` is `api_actor`, the value of `actor.api_key_id` attributes the access to a specific Compliance Access Key or Admin API key.

A match shows that the old key was used. Silence proves less. Some calls leave no activity in the feed, including calls that succeed, so a gap does not show that nobody queried compliance data.